`MODE_EXIT` and `MODE_ENTER` bracket an orchestration mode (default fan-out to parallel subagents) in Anthropic's Python example for the Claude API. The exit message restores the standard opt-in rule of the Workflow tool, which runs subtasks as parallel agents. The entry message asks for the most exhaustive, correct answer over the fastest, calls for the Workflow tool on every substantive task at a size matching the problem's natural decomposition, and allows solo work only on conversational or trivial turns.

```python
MODE_ENTER = (
    "Orchestration mode is on: optimize for the most exhaustive, correct answer rather than "
    "the fastest one. Use the Workflow tool on every substantive task, sized to the problem's "
    "natural decomposition rather than the maximum the tool allows. See the Workflow tool's "
    "description for standing consent, granularity guidance, and quality patterns. Work solo "
    "only on conversational or trivial turns."
)
MODE_EXIT = (
    "Orchestration mode is off. The Workflow tool's standard opt-in rule applies again."
)
```